Two limits govern how Anthropic may use work contributed to claude-tag-plugins: the use may not run contrary to the public benefit, and it may not be inconsistent with Anthropic's bylaws as they stood when the Contribution was made. Anthropic gives this commitment in exchange for the Contributor accepting terms that reach both current and later Contributions. The exchange is written into the project's Individual Contributor License Agreement, v2.2.